# Questions and answers: Claude Code status line fields that depend on version or timing

A status line script receives Claude Code session data as JSON on stdin. Some fields arrive only on newer versions or after a certain moment in the session.

**Which version provides prompt cache statistics?**
`prompt_cache` needs Claude Code v2.1.251 or later. It covers the main conversation and reports figures such as the hit ratio, the misses and whether the cache is warm. Until the main conversation's first API response arrives, the field is absent.

**Why does a gateway user see a spend percentage but no dollar amount?**
Behind a Claude apps gateway, `rate_limits.spend_limit.used_percentage` and `rate_limits.spend_limit.resets_at` require v2.1.251 or later. The estimated spend in `used_usd`, the limit in `limit_usd` and the limit's `period` require v2.1.284 or later on Claude Code and on the gateway alike, and they can be absent.

**When do GitLab merge requests show up?**
From v2.1.234, in a repository with a GitLab remote, Claude Code fills the `pr` fields from the branch's open merge request and sets `pr.kind` to `mr`. A GitHub pull request has no `pr.kind`. The merge request's `review_state` is `draft` for a draft, `approved` when GitLab reports it mergeable, and `pending` for any other open state.

**Why is `prompt_id` missing when a session opens?**
It identifies the user prompt currently being processed, so it is absent until the first user input. Its value is a UUID that matches the `prompt.id` attribute on OpenTelemetry events.